The Constant Contact app for Claude has three tools named for lists and contacts among the 14 on its Claude marketplace listing:

```
createList
putList
bulkImportContactsJSON
```

Two of the names refer to a list. The third refers to a bulk import of contacts and ends in JSON.